A licensed database record with no public URL cannot be linked inline, so an asset-comps analysis cites it by reference number, enters the database name, record ID and access date under Sources, and tells the reader that the figure is licensed data. Only three other situations justify numbered references like [1] or [2]: one source cited five or more times, several sources backing one claim, and a URL over 150 characters that would break reading flow. These four exceptions are set out in the asset-comps writing style guide in Anthropic's anthropics/life-sciences repository.